Claude Fable 5 "aced our trading-analysis evaluations nearly across the board," a customer said in a statement quoted on Anthropic's Claude for financial services page. The customer listed four areas: factual lookup, conceptual reasoning, root-cause analysis and expected-value analysis. It added that it had not seen this kind of performance before. The evaluations were the customer's own.